**Finding GoCardless endpoint, webhook and code sample knowledge in Claude**

API endpoints, integration patterns, webhooks and code samples are four kinds of knowledge useful to someone building a GoCardless payment integration. A plugin listing in the Claude marketplace on claude.com claims comprehensive coverage of all four, "across all supported languages." The listing attributes this knowledge to the GoCardless MCP, offered through the GoCardless plugin for Claude.